**Our customers run our product on whichever cloud they prefer. I'd love one default model whose async compaction works everywhere. Does that exist?**

Six models qualify: Claude Opus 5.5, Claude Opus 5, Claude Opus 4.8, Claude Sonnet 5.5, Claude Sonnet 5 and Claude Haiku 5.5. Each is listed for background compaction (summarizing while the conversation continues) on the Claude API, Amazon Bedrock, Amazon Bedrock (bedrock-runtime), Claude Platform on AWS, Claude Models on Google Cloud (Google managed), and Microsoft Foundry in both its Anthropic-hosted and Azure-hosted forms. The feature is in beta on all of them and needs `compact-2026-09-04`. On bedrock-runtime, it goes through the InvokeModel API with that beta in the request body.